Playground, a plugin in the Claude marketplace, generates interactive HTML explorers that include a prompt output with a one-click copy button. That generated prompt uses qualitative, human-readable language rather than raw value dumps. Because it is written this way, the prompt is ready to be pasted directly into Claude or into other tools.